**Four misconceptions about Inference hooks servers**

Inference hooks let a Claude Enterprise organization (no other organizations have the feature) run an AI security server: an HTTPS service that receives a signed request from Anthropic for each governed request and returns an allow or deny verdict.

**"Getting transcripts means polling the Compliance API."** Polling is one route. An organization that prefers to have transcripts pushed as they happen can run an Inference hooks server that answers `{"action": "allow"}` to everything and stores each frame, meaning the request body that Anthropic sends.

**"An archive should save the frame before it replies."** The order is the reverse. Send the allow verdict first and write to storage afterward, so that your round trip stays out of the critical path of the user waiting for a response.

**"`webhook-id` and `request_id` are two identifiers to track."** They are one value in two places: `webhook-id` is the header and `request_id` is the body field. The value is unique for each delivery. The identifier that really is separate is `reference_id`, which your server returns and which links your records to denials in the Activity Feed.

**"`deny_reason` is a log field for the security team."** Its reader is the blocked end user. An internal code from your scanner leaves that person with no way forward, because only your team can interpret it. Name the fix instead, for example the kind of content to remove from the request.